**Why an unreviewed prompt can reach production sessions**

A service built on Claude Managed Agents can start running a different system prompt from one session to the next without anyone approving it. Two conditions produce this. The service creates sessions with only the agent ID, which selects the latest version, and someone holding a key in the workspace has created a newer version. The call behind it is `agents.update`, which every key in the workspace is able to make and which includes no approval step. Pinning production callers to an explicit version keeps new versions from receiving traffic until they are promoted.